The `claim-chart` skill in Anthropic's litigation-legal plugin (GitHub repository anthropics/claude-for-legal) describes the requests it is meant for. These are requests for a claim chart, an element chart, a proof chart, an infringement or invalidity contention, or an element-by-element mapping. Its description also covers questions phrased like "what are we missing to prove [claim]", where the bracket stands for the claim in dispute.